# Exercise set: predict the Claude API's response

Each item describes one request to the Claude API. Name the status code before reading the answer.

**1.** The request uses API version `2023-06-01` and sets `temperature` to 1.4.
*Answer: 400.* On that version, `temperature` must lie within 0.0-1.0, and 1.4 falls outside the range.

**2.** The developer lowers `temperature` to 0.5 and switches to API version `2026-10-21`.
*Answer: 400 again.* Version `2026-10-21` rejects any `temperature`, `top_p` or `top_k` for every model, so no value passes. The field has to be deleted.

**3.** Extended thinking is on, with a token budget for the thinking:

```json
{
  "max_tokens": 8000,
  "thinking": {"type": "enabled", "budget_tokens": 8000}
}
```

*Answer: 400.* Equal values fail, because `budget_tokens` must be smaller than `max_tokens`. On Claude Opus 5.6, Claude Sonnet 5.6, Claude Opus 5.5, Claude Opus 5, Fable 5/5.1/5.2, Opus 4.8 and Opus 4.7, this form of `thinking` is removed and returns 400 with any numbers; `thinking: {type: "adaptive"}` replaces it.

**4.** The `model` field reads `claude-sonnet-4.6`.
*Answer: 404.* The dot is a typo. The real ID is `claude-sonnet-4-6`.

**5.** An old script names a model ID, spelled correctly, for a model that has since been retired.
*Answer: 404.* Retired model IDs produce Not Found.

**6.** The body is valid and the model is current, but the URL path is not a Claude API endpoint.
*Answer: 404.* An invalid endpoint shares the status code with the model ID problems in items 4 and 5, so both the path and the `model` value deserve a look.